**Briefing: audience, team data and access in the Omega Point connector for Claude**

**Who it is for.** In its Claude marketplace listing, Omega Point names three audiences: hedge funds, asset managers and allocators. It describes itself as the AI-native investment intelligence platform for those groups. The company says it brings institutional risk, performance and factor analytics together in one place and turns market, index and portfolio data into decisions.

**A team's own data.** Users are not limited to the data Omega Point's partners supply. A firm can host its proprietary quant scores, its per-security exposures and its custom classifications as content sets, which is Omega Point's term for these hosted signals. The aim Omega Point gives is that everyone on the team works from one shared source of truth, used alongside the company's partner data ecosystem.

**Access.** An Omega Point account is a prerequisite for the connector. Authentication uses each person's own credentials, and what a user can see is limited to the data that user is entitled to.

**Company statements on data handling.** Omega Point makes two statements in the listing. The first reads, "Omega Point never trains models on your data." The second is that the company is SOC 2 Type II certified. Both are Omega Point's own claims about itself.